Three volunteers at a community garden each have a job to finish before the spring meeting. One holds last year's harvest figures, one needs background on composting that nobody has gathered yet, and one wants a blank plot-assignment sheet with nothing to start from. They want to know whether one tool can serve all three.

Claude's file creation feature, which Anthropic announced on September 9, 2025, covers each starting point. Claude creates actual files from a user's instructions, whether it is working from uploaded data, researching information or building from scratch. The first volunteer would upload the harvest figures, the second would ask for the topic to be researched, and the third would simply describe the sheet. In every case the result is a real file, such as a spreadsheet, document, slide deck or PDF.